**Briefing: careful interpretation in Google Search Console – Automations.app**

**The plugin.** The Claude marketplace on claude.com lists Google Search Console – Automations.app, a set of 12 skills for Google Search Console. All are described as read-only. The stated areas are SEO (search engine optimization) reporting, click-drop diagnosis, CTR (click-through rate) opportunities, URL inspection, indexing and sitemaps. This briefing covers three skills whose descriptions include a distinction or caution about how the data is read.

**Indexing exclusions.** An exclusion in Search Console's Page indexing report can be expected or can be a sign of trouble. The `gsc-page-indexing-triage` skill is described as telling those two cases apart. It reads the report's trends and exclusions by template.

**Segments.** For comparisons by device, country and locale, the plugin offers `gsc-device-country-segments`. The listing says that it makes these comparisons "without misreading traffic-mix shifts or inferring language from country". A traffic-mix shift is a change in the share of traffic coming from each segment. The second caution means that a country value is not treated as evidence of language.

**Overlap between pages and queries.** Suspected keyword cannibalization, where a site's own pages compete for one search query, falls to `gsc-page-query-overlap`. It draws on Search Console query-by-page evidence and treats cannibalization as a possibility to investigate. URL swaps and duplicate landing pages that are unhelpful are the other two issues it looks into.

**Quick reference.**
- Page indexing report, by template: `gsc-page-indexing-triage`
- Device, country and locale performance: `gsc-device-country-segments`
- Query-by-page evidence: `gsc-page-query-overlap`